A risk-minded member of an investment committee asks what the stock would be worth if growth disappoints, and what it would be worth if things go well. The scenario-based valuation in Task 3 of the initiating-coverage skill, from anthropics/financial-services, lays out bear, base and bull cases.

Each case has a probability, revenue CAGR (compound annual growth rate), EBITDA margin, discounted cash flow (DCF) value, comps multiple and weighted-average value. The table then reports a probability-weighted expected value. The template's rows, with made-up figures in that column order, are:

```
Bear Case   20%         18%      28%       $38      11.5x     $42
Base Case   60%         25%      32%       $46      13.8x     $59
Bull Case   20%         32%      36%       $58      16.0x     $82
```

The example's probabilities are 20% bear, 60% base and 20% bull. The workflow's quality checklist confirms that all three scenarios were analyzed.